**Silent drops on older versions**

On older Claude Code releases, a receiving session's inbox could discard a message from another of your sessions, and the sending session heard nothing about it. The absence of an error on those releases therefore doesn't show that the recipient read the message. That silence applied to every version before v2.1.238, none of which displayed `Cross-session message was dropped at the recipient session's inbox`.